**Which types does the `file:` argument accept when uploading to Claude with the PHP SDK? I'd like to pass an open stream straight in.**

It accepts two types: a `FileParam` object or a string. An open handle from `fopen()` is neither, so giving it directly to `$client->files->upload()` throws a `TypeError`. Wrap the handle with `FileParam::fromResource()` instead:

```php
use Anthropic\Core\FileParam;

$handle = fopen('notes.txt', 'r');
$file = $client->files->upload(
    file: FileParam::fromResource($handle, contentType: 'text/plain'),
);
```

Swapping the handle for the filename string is not a fix, since the Anthropic PHP SDK uploads a plain string as the file's contents rather than opening it as a path. The Files API call shown here uses no beta header and needs SDK 0.43.0 or later.